**Blocking tools that users' mods add**

Keeping mod-added tools out of Claude Code calls for stopping user-installed mods from loading. Locking down MCP with a fixed server file is not enough. The reason is that Claude Code itself creates an MCP server whenever a mod adds tools, and this server is one of the exceptions that continue to load after an administrator deploys `managed-mcp.json`.